Priya leads a small support team at a software company and wants to watch an AI agent work through realistic tickets before she considers building one. A colleague has pointed her to Anthropic's agent-sdk-workshop repository, but she doesn't know where to begin.

The customer-support breakout in that repository fits her goal. It is a hands-on exercise in which an agent handles sample support tickets, and she starts it with one command:

```
./workshop breakout customer-support
```

The agent's starting instructions, its system prompt, are the `SYSTEM_PROMPT` in `config.py`. That prompt tells the agent to look up the customer, search the knowledge base, and add a note explaining its reasoning when a ticket requires account changes, refunds, or engineering work. Priya can read `SYSTEM_PROMPT` first, run the default task T-1047, and then change the prompt to compare results.